An administrator who gives a model the 1M-token window in Claude Desktop by using `supports1m`, or by marking the model as supporting 1M tokens in the LLM gateway's model list, has a matching change to make on the gateway. The gateway must be configured to accept one particular value in the `anthropic-beta` request header, and that value is `context-1m-2025-08-07`.